**`/effort status` and `/effort` after a fallback**

`/effort status` shows the effort level set for a Claude Code session, including after a safety flag has switched the session to a fallback model. `/effort` changes that level. Once the user chooses an effort level, the level of the flagged request no longer carries over to the fallback model.